**Documented error band: why the screen relies on it**

The documented error band is the range against which the cost-plausibility screen judges a projected cost in a Claude model × effort search. The screen uses a band because projections have missed in both directions when measured: about 2× on the optimistic side and 2.8× on the pessimistic side. Given misses of that size, a bare point estimate cannot establish that a tier's low-effort cell is unable to come in under the next tier down's medium-effort cell. The price condition for exclusion is met only when no projection in the band does so.